To confirm that a Zoom Windows Meeting SDK listener implements every method, list its `override` lines and compare them with the SDK's count:

```bash
grep "override" src/AuthServiceEventListener.h
```

Looking up one method's signature in an SDK header takes a different search, shown here for `onAuthenticationReturn`:

```bash
grep -A 5 "onAuthenticationReturn" SDK/x64/h/auth_service_interface.h
```

For a full list of the SDK's pure virtual methods, search all the headers at once:

```bash
grep "= 0" SDK/x64/h/*.h
```

All three checks come from the quick reference commands in the Zoom plugin's Virtual Method Implementation Guide.